"Delete account" is the option on claude.ai that permanently removes a Claude account from the web. To reach it, go to claude.ai, click your initials or name in the lower left corner, and select "Settings," or navigate directly to Settings > Account. Click "Delete account" and follow the prompts. Pro and Max subscribers should first cancel and let the subscription lapse. Some accounts must go through Anthropic's support team, which account settings will note.